**The token endpoint gave me a 502. I know about the 30-second window, but when does the clock start?**

It starts when `auth.claude.com` replaces the refresh token, a moment that your app can't see. In Linked billing (Claude Platform OAuth, a Beta Service), a `5xx` other than a `503` refusal, or a network drop after the request went out, means that the refresh might have worked. A `503` refusal is one with a `retry-after` header and top-level `"type": "error"` in the body. After your 502, send the same token once more, right away. The server must receive that second request within 30 seconds of the replacement, so count from when you sent the first request, and leave time for the second one to arrive.